# What the List Dreams endpoint returns

The Claude API has a beta endpoint, List Dreams, that reports the dreams in a workspace. A client calls it with `GET /v1/dreams`, and the most recent dreams come first.

The response body has two top-level keys. `data` is an array of `BetaDream` objects, the API's type for one dream, covering the current page in newest-first order. `next_page` is a cursor string that points to the following page, or `null`.

The example response shows the shape of one entry in `data`, with placeholder values:

```json
{
  "id": "id",
  "archived_at": "2019-12-27T18:11:19.117Z",
  "created_at": "2019-12-27T18:11:19.117Z",
  "ended_at": "2019-12-27T18:11:19.117Z",
  "error": {"message": "message", "type": "type"},
  "inputs": [{"memory_store_id": "x", "type": "memory_store"}],
  "instructions": "instructions",
  "model": {"id": "x", "speed": "standard"},
  "output_behavior": {"type": "create_new"},
  "outputs": [{"memory_store_id": "memory_store_id", "type": "memory_store"}],
  "session_id": "session_id",
  "status": "pending",
  "type": "dream",
  "usage": {
    "cache_creation_input_tokens": 0,
    "cache_read_input_tokens": 0,
    "input_tokens": 0,
    "output_tokens": 0
  }
}
```

Each object carries an `id` and has `type` set to `"dream"`. Three fields hold timestamps: `created_at`, `ended_at` and `archived_at`. The `status` here is `pending`, and `error` is an object with a `message` and a `type`. The `model` object has an `id` and a `speed`, while `instructions` and `session_id` appear as strings.

Both `inputs` and `outputs` are arrays. In this example their entries have the type `memory_store` and name the store in `memory_store_id`. The `output_behavior` object has the type `create_new`. Token counts sit under `usage` in four fields: `input_tokens`, `output_tokens`, `cache_creation_input_tokens` and `cache_read_input_tokens`.